After moving her company's MCP rules into a gateway policy, an administrator notices that servers staff add to Claude Desktop ignore them. Claude Desktop (v5.1231.0 or later) doesn't read these lists from a gateway policy or a `policyHelper`. Two steps make the lists cover user-added servers.

First, she puts `allowedMcpServers`, `deniedMcpServers` and `allowManagedMcpServersOnly` in the managed settings source that ranks highest. Second, she uses the right entry types. A server is allowed by a `serverCommand` entry, or by a `serverName` entry when the allowlist holds no `serverCommand` entries. Either type can deny one.

```json
{
  "allowManagedMcpServersOnly": true,
  "allowedMcpServers": [
    { "serverCommand": ["python", "/usr/local/bin/approved-server.py"] }
  ],
  "deniedMcpServers": [
    { "serverName": "dangerous-server" }
  ]
}
```

By default, the check runs in local Code tab sessions, not in Chat or Cowork.